**Q: I'm still learning SQL. How do I put the previous row's value next to the current one, or grab a user's first and last status?**

Window functions handle both, and the `sql-queries` skill in Anthropic's data plugin shows the forms. `LAG(value, 1)` returns the previous row's value and `LEAD(value, 1)` returns the next row's, each over a window partitioned by `entity` and ordered by `date_col`. For first and last values, the skill writes `FIRST_VALUE(status)` and `LAST_VALUE(status)` with the full frame, `ROWS BETWEEN UNBOUNDED PRECEDING AND UNBOUNDED FOLLOWING`.

```sql
LAG(value, 1) OVER (PARTITION BY entity ORDER BY date_col) as prev_value
LEAD(value, 1) OVER (PARTITION BY entity ORDER BY date_col) as next_value

FIRST_VALUE(status) OVER (PARTITION BY user_id ORDER BY created_at ROWS BETWEEN UNBOUNDED PRECEDING AND UNBOUNDED FOLLOWING)
LAST_VALUE(status) OVER (PARTITION BY user_id ORDER BY created_at ROWS BETWEEN UNBOUNDED PRECEDING AND UNBOUNDED FOLLOWING)
```